**Server-side conversation storage sounds like caching to me. Can I strip the `cache_control` breakpoints out once I adopt Claude message threads?**

Keep them. A message thread (Messages API beta, header `message-threads-2026-08-12`) stores the conversation so that later requests send only new messages, but it does not cache anything for you. You still choose the prompt cache breakpoints as you would without a thread, although some caching limits differ inside a thread.

Two related assumptions are also wrong: threads do not change pricing, and they do not change rate limits. The benefit is smaller requests and a lower, steadier time to first token in long loops such as an agent's tool loop, where each turn would otherwise upload, validate and tokenize the whole conversation again.